**`run_until_finished` compared with its counterparts**

`runner.run_until_finished` in Anthropic's Ruby SDK gives back a collection holding all messages from the tool runner, the beta helper that executes tools for Claude. Similar-sounding methods in other SDKs behave differently. Python's `until_done()`, PHP's `runUntilDone()`, C#'s `RunUntilDoneAsync()` and Go's `RunToCompletion(ctx)` each provide the final message alone. With `runner` created by `client.beta.messages.tool_runner(...)`, Ruby code iterates over the result:

```ruby
all_messages = runner.run_until_finished
all_messages.each { |msg| puts msg.content }
```